At the time a Claude Managed Agents session is created, a snapshot of its `agent` is taken, and that snapshot serves as the resolved agent definition for the `session`. A developer who wants to know which agent definition a session was created with reads this object, which the beta Sessions API names `BetaManagedAgentsSessionAgent`.